**My product manager keeps asking why a draft got sent back for another round. We use outcomes in Claude Managed Agents. Which field do I show her?**

Show her `explanation` from the `span.outcome_evaluation_end` event. In Managed Agents (beta), a separate grader scores each iteration of the agent's work against your rubric, and when it finishes it emits that event with a `result` and an `explanation` text. A passing round, for instance, includes:

```json
{
  "result": "satisfied",
  "explanation": "All 12 criteria met: revenue projections use 5 years of historical data, ..."
}
```

Nothing comparable is available earlier. The `span.outcome_evaluation_ongoing` heartbeat carries `outcome_id` and tells you that the grader is working, but its reasoning is opaque and the heartbeat reveals none of it. The answer to "why" arrives only once the round ends.